A support engineer who avoids the mouse uses a ticket form that a colleague built as a Claude Code mod, a plugin that draws its own interface. The form has a text field, a priority list, and a save button on the `s` key. When he types `s` in the field, he gets the letter and nothing is saved.

That is how keys work while a mod's pane or band has keyboard focus. Tab moves to the next control. Enter presses the focused `Button`, submits the focused `Input`, or picks in a `Select`. A button's hotkey presses that button, but while an `Input` has the focus, every printable key goes to the field.

To save, he presses Tab to leave the field and then types `s`, or tabs to the button and presses Enter. In the VS Code extension hotkeys do nothing, so he uses Enter or a click.